Deleting is the step that removes a session's transcript: until you take it, the transcript persists, since sessions are stateful resources. That holds for Claude Managed Agents, which is in beta. The feature's zero data retention (ZDR) eligibility is "not eligible", with a single carve-out for Managed Agents that are self-hosted under Legacy ZDR.